**Q: How do I get Claude to do one of those deeper investigations, and what happens after I ask?**

You toggle on the Research button in Claude. That makes available the advanced Research mode that Anthropic announced on May 1, 2025. As Anthropic describes the process, Claude breaks your request down into smaller parts and investigates each part deeply, drawing on hundreds of internal and external sources. It then compiles what it found into a comprehensive report. The places it can search include the web, your Google Workspace and any applications you have connected through Integrations, Anthropic's feature for linking apps and tools to Claude.